Reaching a private MCP server from code, through an Anthropic MCP tunnel, starts with its URL: the host is `<subdomain>.<tunnel-domain>`, and the path is the one the upstream server serves, `/mcp` for FastMCP. That URL goes into an `mcp_servers` entry, and a `tools` entry refers to the server by name:

```json
"mcp_servers": [{"type": "url", "name": "echo", "url": "https://echo.<tunnel-domain>/mcp"}],
"tools": [{"type": "mcp_toolset", "mcp_server_name": "echo"}]
```

Sent with `anthropic-beta: mcp-client-2025-11-20` and an API key from the workspace where the tunnel was created, these fields form the Messages API call shown by `/create-docker-mcp-tunnel`.